A setup script at an interior-design software firm reads a Console Admin API key from the environment, and the developer plans to use it to save the firm's storage buckets and encryption key with Anthropic. The firm is preparing to serve Claude to design studios with Enterprise Frontier Safeguards (EFS) on Google Cloud, a beta feature (Preview on Google's side) that stores retained prompts and responses in the firm's own bucket.

The plan needs a different credential. Registering a key and saving buckets are Admin API calls, yet a Console Admin API key can't save buckets or keys. The developer signs in with admin access through the `ant` CLI instead:

```bash
unset ANTHROPIC_API_KEY
ant auth login --profile admin --admin
export ANTHROPIC_AUTH_TOKEN=$(ant auth print-credentials \
  --profile admin --access-token)
```

The exported token is short-lived, so a later 401 error calls for running the `export` line once more.